**Session memory: what it contains, who writes it and where it lives**

A *session memory* is the compacted form of a long conversation with Claude. The Claude Cookbook recipe "Session memory compaction" builds one in Python with the Anthropic SDK and `claude-sonnet-4-6`.

The recipe's example summary, produced for a story-writing session, has six parts. User Intent states what the person asked for. Completed Work lists the approved plot, the characters, the outline and the drafted chapters. Errors & Corrections notes ideas that the user explicitly rejected. Active Work says where the story stands, Pending Tasks names the chapters still to draft, and Key References keeps details such as addresses and the timeline.

In the `InstantCompactingChatSession` class, ordinary turns and summarizing proceed separately. With `client = anthropic.Anthropic()` and `MODEL = "claude-sonnet-4-6"`, each turn sends this request:

```python
response = client.messages.create(
    model=MODEL,
    max_tokens=3500,
    system=self.system_message,
    messages=add_cache_control(self.messages),
)
```

The helper `add_cache_control` enables prompt caching by putting `cache_control` on the last user message. Claude's answer, read from `response.content[0].text`, is appended to `self.messages` as the assistant message.

Summaries are written on a `threading.Thread` in the background, so the chat is not blocked. Because the class uses daemon threads, the program can still exit while background work is under way.

Storage is where the demo and a real deployment differ. The demo keeps the compacted conversation in memory, in `self.session_memory`. In production you would write it to a file, `session_memory.md` in the recipe's naming.